The team behind a city parking-meter app has Claude summarize outage reports automatically each night. When meter 4417 fails again, a developer types the number into search, hoping to pull up every nightly summary that mentioned it. None appear.

The nightly job is a scheduled task that runs in the cloud, and the organization is on Claude Enterprise with a customer-managed encryption key (CMEK). Cloud runs of scheduled tasks count as Cowork sessions in the cloud, which aren't indexed. Search can match a run's title, but not the text inside the run.

To find the meter, the developer searches by title and reads the runs themselves. The lack of an index doesn't affect encryption: for scheduled tasks in the unified Claude experience, which brings chat and Cowork together, each task's name, its instructions, and the content of its runs are encrypted with the organization's key.